**The Bash tool's timeout and the tau2-bench grid**

The Bash tool has a hard 10-minute timeout that applies even to background tasks, according to the tau2-bench reference file of Anthropic's eval-audit-and-sweep skill from the "Picking the Right Model" workshop. A cell in the sweep is one combination of model, thinking setting and effort. A subset of the grid, for example one model at low concurrency, may finish under the limit, but the full 14-cell × 3-trial grid usually will not.